During a quarterly cleanup, an operations lead at a consultancy must document which old Claude usage reports were removed for good and by whom. Her current method is a handwritten checklist.

The Compliance API keeps this record as the `claude_insights_report_deleted` activity. It is written when an archived Smart Report is permanently deleted and its document removed. The person deleting it is either an organization admin or the delegate who ran the report, a member the organization allowed to run reports on a limited scope. She retrieves the events like this:

```
GET /v1/compliance/activities?activity_types[]=claude_insights_report_deleted
```

Each entry names the deleted report in `report_id`, for example "insr_01HX...", and the person in `actor`. Removal of the document does not always mean removal from the report list; the optional `purge_confirmed` field says whether that also happened.